**A conversation on the first day of wiring CI to Claude**

Priya had just joined the team, and Tomas was explaining how their GitHub Actions jobs would reach the Claude API through Workload Identity Federation (WIF).

"Which credential does the job send to Claude?" she asked.

"There are two tokens, and only the second one is used for Claude API calls," Tomas said. "Each workflow run can ask GitHub's hosted issuer, `https://token.actions.githubusercontent.com`, for a signed identity token. That is a JSON Web Token, or JWT. WIF trades it for a short-lived Anthropic access token, and the CI job uses that access token on its Claude API calls."

"So I change the workflow file and I'm done?"

"That covers GitHub's half. There, the workflow grants `id-token: write` and saves its OIDC token to a file. Anthropic's half needs three resources: a federation issuer, a service account and a federation rule."

Priya opened the Claude Console. Tomas pointed her to the Workload identity page at `platform.claude.com/keys/workload-identity`. "Click **Connect workload** and pick the **GitHub Actions** tile. The wizard takes you through registering the issuer, creating the service account and creating the rule. If we would rather script it, the same issuer and rule values can go to the Admin API."

"What could block me halfway through?"

He counted three things. She needed permission in their Anthropic organization to create service accounts, federation issuers and federation rules. She needed a repository where she could edit workflow files and grant `id-token: write`. She also needed the Anthropic organization ID, which the Console shows at `platform.claude.com/settings/organization`.